Writing the sensitive parts of a memo yourself while AI puts together the summary slides is one way to divide work. Another is to have Claude assist with exploratory data analysis and keep the final checks for yourself. Anthropic uses these cases to show that decisions made around AI use count as much as the conversation with an agent, on which most AI learning focuses almost exclusively. Deciding what to delegate and what to keep is accordingly part of what Claude Academy asks learners to consider.